`invalid_metadata` is an error code of Update Work Item, the beta Claude API endpoint `POST /v1/environments/{environment_id}/work/{work_id}`. It comes with HTTP status 400 and signals a problem in the `metadata` body parameter: too many keys, a key or a value that is too long, or a reserved key. The error message names each problem that was found, and the code appears in `error.details.error_code`.